**I skimmed the tools on Ramp's Claude marketplace page a while ago, and I remember most of them starting with "load". Is that accurate?**

Your memory is right. Of the 17 tools that the Ramp listing in the Claude marketplace names, twelve begin with the prefix `load_`. Three of them have "spend" in the name: `load_spend_export`, `load_spend_exports` and `load_spend_programs`. The other nine are `load_purchase_orders`, `load_cards`, `load_limits`, `load_entities`, `load_departments`, `load_users`, `load_memos`, `load_locations` and `load_vendors`. That leaves five tools on the Ramp listing whose names start with something else.